The Valuation Reviewer is a Claude Managed Agent template kept in Anthropic's GitHub repository anthropics/financial-services, in the directory `managed-agent-cookbooks/valuation-reviewer`. It does three things. It ingests GP packages, meaning valuation packages provided by a fund's general partner (GP). It runs a valuation template. It then stages reporting for limited partners (LPs). The agent only stages that reporting, since LP reports still require IR and CCO sign-off outside the agent.